# Troubleshooting: missing, empty or repeated entries in Claude compliance activities

These symptoms concern skill and in-app survey activities returned by the Claude API endpoint `GET /v1/compliance/activities`.

**A skill changed, but no skill activity appears.** Check whether the skill works as a plugin, because such a skill is logged under plugin types. Look for `claude_plugin_version_created` in place of `claude_skill_version_created`, for `claude_plugin_served_version_updated` in place of `claude_skill_served_version_updated`, and for `claude_plugin_security_scan_override_updated` in place of `claude_skill_security_scan_override_updated`.

**Members get a new skill version, yet no `claude_skill_served_version_updated` exists.** That activity covers updates to the served version, meaning the version members get: a choice by an administrator or the owner, a saved version becoming served, or publication of an accepted library submission into the skill. A version that is served as soon as it is saved may be visible only as `claude_skill_version_created`, so search for that type too.

**A survey is over, but there is no `claude_survey_closed`.** The feed writes this activity only when an organization admin closes an in-app survey ahead of its end date, which stops the collection of responses; `survey_id` says which survey. Reaching the end date records no event.

**`survey_name` is blank on `claude_survey_created`.** The field is deprecated and always empty, since the name is no longer recorded. Identify the survey by `survey_id`, a tagged ID such as "srvy_01HX...".

**One answer produced several `claude_survey_response_submitted` records.** This activity marks a member's response to an in-app survey that their organization runs. A retried submission can create more than one record for the same response. The record carries `survey_id` but omits the response content.